To read a 10-K's business description (Item 1), Risk Factors (Item 1A) or Management's Discussion & Analysis (Item 7) with the `edgartools` package, index the object that `filing.obj()` produces; that object also holds the financials. For a 10-Q the keys follow Part/Item naming instead. Searching the full document calls for `filing.text()`, which gives plain text. These passages run long, so the Research Desk workshop's `edgartools-sec-data` skill asks for only the needed parts in a reply, never entire sections.

```python
from edgar import Company

filing = Company("NVDA").get_filings(form="10-K").latest()
tenk = filing.obj()
mda = tenk["Item 7"]
```